# How to find the "Deck and facilitator guide" lesson on Claude Academy

"Deck and facilitator guide" is a lesson inside "AI Fluency for pK-12 Train the Trainer", a four-lesson course on Claude Academy (academy.claude.com). These steps lead to the lesson and confirm that it is the right one.

1. Open the lesson at this address:

   ```
   https://academy.claude.com/courses/ai-fluency-for-pk-12-train-the-trainer/deck-and-facilitator-guide
   ```

2. Check the label on the page. It reads "Lesson 3 of 4 · AI Fluency for pK-12 Train the Trainer", and the breadcrumb trail runs from Academy to Courses to the course name.
3. Set aside time for it. Claude Academy lists this lesson at 30 minutes.
4. To take the course in sequence, finish the two earlier lessons first. The course starts with "Introduction: From learner to trainer" and continues with "How to use the kit". The "Previous lesson" link on the lesson 3 page points to "How to use the kit".
5. To move on afterward, follow the "Next lesson" link. It points to "Learner workbook", the fourth and final lesson.

A learner who arrives at "Deck and facilitator guide" after working through the course in order has two lessons behind them and one still ahead. The 30-minute figure belongs to this one lesson, so it is not an estimate for the full course.